Starting, stopping and muting audio in a Zoom Video SDK for Linux session are done with `startAudio()`, `stopAudio()` and `muteAudio(true)`. Raw data callbacks are enabled with `subscribe()`, and its counterpart is spelled `unSubscribe()`, with a capital S. In the Linux guide of the Zoom plugin (anthropics/knowledge-work-plugins), these five methods are called on an `IZoomVideoSDKAudioHelper`, obtained from the SDK object `video_sdk_obj` as follows:

```cpp
IZoomVideoSDKAudioHelper* audio = video_sdk_obj->getAudioHelper();
```